A school timetabling tool still runs on a Claude model from before the 4.6 generation, and its maintainer wants the model to reason through room clashes before proposing a schedule. For these older models, the Anthropic C# SDK turns thinking on with a fixed budget of tokens, assigned to `Thinking` in `MessageCreateParams`:

```csharp
MaxTokens = 16000,
Thinking = new ThinkingConfigEnabled { BudgetTokens = 8000 },
```

Two limits apply to `BudgetTokens`: it must be at least 1024, and it must be less than `MaxTokens`. The value 8000 meets both against a `MaxTokens` of 16000, while 512 would be too small and 16000 too large. This form belongs to older models. It is deprecated on Opus 4.6 and Sonnet 4.6, and it returns a 400 on Fable / Mythos 5/5.1/5.2, Opus 4.7+ and Sonnet 5+.